Players keep catching a board game rules helper quoting house rules from fan forums as if they were official. Its developer has tried asking Claude in the prompt to stick to publishers' websites and would prefer a setting in code.

The app is written in Swift with Claude for Foundation Models, the beta package that connects Claude to Apple's Foundation Models framework on the OS 27 betas. Two of its server tools, which run on Anthropic's infrastructure, can be narrowed: `.webSearch` and `.webFetch`. Each accepts an optional `domains` filter in one of two forms. `.allowing([...])` takes the publishers' domains, and `.blocking([...])` takes the forums to shut out. Each tool also accepts an optional `maxUses`, shown here for Claude Sonnet 5, where `auth` is the app's credential:

```swift
let model = ClaudeLanguageModel(
  name: .sonnet5,
  auth: auth,
  serverTools: [.webSearch(maxUses: 3), .webFetch(maxUses: 2)]
)
```